Fatima writes the newsletter for an independent bookshop. The first draft she got from Claude Cowork was accurate but shaped nothing like the issue her readers loved last autumn, and she isn't certain which angle suits the new campaign anyway.

Two practices improve the draft. The first is to add an example to match: she drops last autumn's issue into the working folder, the folder on her machine that she pointed Claude at, and Claude matches its structure and voice. The second is to ask for options by adding this to the prompt:

```
draft three versions with different angles
```

She then picks the version that works best. The example addresses shape and voice, while the three versions help when the angle is still open.